Suppose a developer wants to send 250 screenshots to the Claude API in one call. Under the earlier cap of 100 images or PDF pages per request, that set was too large. Starting March 13, 2026 it fit, provided the request used the 1M token context window, because the ceiling in that case rose to 600. Anthropic called this per-request count of images or PDF pages the media limit.